A Claude API response containing `"type": "federation_issuer"` describes an external OIDC identity provider registered by an organization. Alongside that type value, the response carries the issuer's `id`, `name` and `issuer_url`, the nested objects `jwks` and `poll_status`, and the fields `check_jti`, `max_jwt_lifetime_seconds` and `jwks_polling_disabled_at`. This shape comes back from the beta call `GET /v1/organizations/federation_issuers/{federation_issuer_id}` and is named `BetaFederationIssuer`.